Once a Zoom project has been routed to a contact-center workflow, Claude needs background material for the build: app, web or native integrations, engagement context and state handling, campaigns, callbacks, and version-drift troubleshooting. The partner-built Zoom plugin keeps that reference material for Zoom Contact Center in `partner-built/zoom-plugin/skills/contact-center/SKILL.md`, inside the GitHub repository anthropics/knowledge-work-plugins. That file defines the skill named `build-zoom-contact-center-app`, whose slash name is `/build-zoom-contact-center-app`.